**Getting a multi-agent workflow for every substantive task in VS Code**

To have Claude plan a multi-agent workflow for each substantive task you give it during a session, use the model picker of the Claude Code VS Code extension. Two conditions apply: the model must support the control, and dynamic workflows are required. The effect covers the session in which you turn it on. Type `/model` in the prompt box or click the model name, then turn on the switch labeled **Ultracode**.